# Case study: a math tutoring app and its "show reasoning" panel

A tutoring app holds long Messages API conversations with students and displays the model's summarized thinking in a side panel. After the team switched from Claude Haiku 4.5 to Claude Haiku 5.5 with adaptive thinking, they noticed two changes.

**The panel went blank.** Thinking blocks still arrived, but each carried just a `signature`, and its `thinking` field was empty. That is the default on Claude Haiku 5.5. Summaries came back once the request asked for them:

```json
"thinking": { "type": "adaptive", "display": "summarized" }
```

**Input tokens climbed faster as sessions went on.** Claude Haiku 4.5 holds on to the thinking from the latest turn only. Claude Haiku 5.5 leaves thinking blocks from earlier turns in context, where they count as input. For a lesson with many exchanges, the team turned to thinking block clearing, which removes the older blocks.

The second finding prompted a check of the spreadsheet used to price a tutoring session. All of its token figures had been measured on Claude Haiku 4.5, and none could be carried over: for the very same text, Claude Haiku 5.5 reports larger numbers in `usage` fields and in token counting results. The team ran its prompts through token counting again with `model` set to `claude-haiku-5-5`, then multiplied the fresh counts by Claude Haiku 5.5's own prices. They paid particular attention to the longest sessions, because Claude Haiku 5.5 has higher prices for long prompts.